**`reach` and `content_scan` tests for flagging plugins**

`reach` and `content_scan` are the plugin fields that a security inventory tests in the Claude Enterprise Plugins API. Flag a plugin that meets any one of these tests:

- `reach` is `remote`, for example because it declares an MCP server or a CLI.
- `content_scan.assessment` is `warn`, `fail`, or `unknown`.
- `content_scan.status` is `errored`, in which case there is no `assessment`.

A failed scan that was allowed in claude.ai can be reported as `warn`. Omit `warn` only if you accept every failed scan allowed there.